**Our team lives in pull requests. I thought Claude Code was just something you drive yourself in a session, so can Claude be part of the PR process too?**

It can. Claude can be wired into pull requests with managed code review and with the GitHub action. Claude Academy's course Claude Code in Action covers both under automating repeat work, together with routines (prompts scheduled on Anthropic infrastructure) and headless mode (for jobs that need your own pipeline). The course expects that you already use Claude Code for single prompts and have basic familiarity with Git and the command line.